On an older, overloaded laptop, a systems administrator named Greg uses Claude Code with PowerShell. He notices that when the PowerShell parser is slow, a second attempt starts while the first is still going, and his machine has little room for both.

An environment variable for this arrived in Claude Code 2.1.333 on November 30, 2026: `CLAUDE_CODE_DISABLE_POWERSHELL_PARSER_OVERLAP`. Set to `1`, it stops a slow PowerShell parser before its retry starts, so the two don't run together. Greg sets it in his PowerShell session before launching Claude Code:

```powershell
$env:CLAUDE_CODE_DISABLE_POWERSHELL_PARSER_OVERLAP = "1"
claude
```

The retry still happens with the variable set. The difference is that the slow parser is stopped first.